An agent in a swarm needs its identity, its coordinator and its assignment recorded somewhere, and the multi-agent-swarm Claude Code plugin puts all of them in one markdown file. The frontmatter fields are `agent_name`, `task_number`, `pr_number`, `coordinator_session`, `enabled`, `dependencies` (a list, for example `["Task 3.4"]`) and `additional_instructions`. Below them, the markdown body describes the task; in the sample from the plugin-dev toolkit it lists requirements, success criteria and coordination notes for building JWT-based authentication. That file is `.claude/multi-agent-swarm.local.md`.